**Where the extra text comes from**

A platform engineer named Tobias reviews a teammate's Claude Agent SDK release bot. He wants a list of what Claude is told beyond the prompts in the code, since nobody on the team wrote a commit trailer instruction.

That material arrives as system reminders, which are text that Claude Code adds to the conversation next to the prompts the application sends. Among those most likely to change an agent's behavior are these:

- Project instructions: the CLAUDE.md files loaded by the `settingSources` option.
- The active output style's instructions, in the main conversation.
- The `Co-Authored-By` trailer and pull request footer from the `attribution` setting.
- Text that hooks return as `additionalContext`.
- Names and descriptions of the skills Claude can call.
- Names and descriptions of the subagents Claude can start.

The trailer instruction that Tobias noticed is the `attribution` item.